Privacy mode, a setting in Claude's Personal Finance beta, hides the user's balances from view. Its reach stops there: the user's chats are not hidden while privacy mode is on. The Claude changelog stated both points together on December 18, 2026, describing the mode as hiding balances in Personal Finance while noting that chats remain visible.